The performance-report skill in Anthropic's marketing plugin describes five simple forecasting approaches. Linear projection extends the current trend line forward and is useful for stable metrics. A moving average smooths noise by averaging the last 3-6 periods. Year-over-year comparison takes last year's pattern as a baseline, adjusted for growth rate. Funnel math forecasts outputs from inputs, so that X leads at a conversion rate of Y yield Z customers. Scenario modeling produces best case, expected case and worst case projections.